How an organization connects Sisense to Claude depends on where its Sisense runs. A self-hosted deployment is connected by adding a custom connector that uses the deployment's own `/mcp` URL. An organization on Sisense Managed Cloud can use the "Add to Claude" button, which is limited to that hosting type. The button appears on the Claude marketplace listing for Sisense MCP.